Each time Priya opens Claude Code on her team's project, she pastes in the same note: which libraries the team prefers, how the services are laid out, and what to check before approving a change. When she forgets, those rules are missing from the session.

A `CLAUDE.md` file replaces the pasted note. It is a markdown file that Priya adds to the project root, and Claude Code reads it at the start of every session. It is the place for coding standards, architecture decisions, preferred libraries, and review checklists.

She may not need a new file at all. If the repository already contains an `AGENTS.md` written for other coding agents, Claude Code can read that file in place of a `CLAUDE.md`.